**Q: Where do I type account-wide instructions in Claude? A coworker told me to look under "Account" in Settings and I don't see it there.**

Your coworker is describing the older Settings layout. The setting is called Instructions for Claude, and in the current layout you reach it like this:

1. Click your initials in the lower left corner.
2. Select "Settings," then "Your Claude."
3. Write your instructions under "Instructions."

In the older layout the first step is the same, but after "Settings" you select "Account" and write under "Instructions for Claude." On either path, the text you add is applied to all of your conversations with Claude.